**`auth.mcp_oauth.access_token_wo`**

`access_token_wo` holds the OAuth access token that is sent to the MCP server. It sits in the `auth.mcp_oauth` block of the Anthropic Terraform provider's `anthropic_beta_vault_credential` resource and is a sensitive, write-only string, so setting it needs Terraform 1.11 or later. Terraform never stores the value and cannot tell when it changes. Its companion, `access_token_wo_version`, can be set to any number; changing that number sends the configured token to the API in place.

```terraform
mcp_oauth = {
  access_token_wo         = "example_access_token"
  access_token_wo_version = 1
}
```